**Comparing `setup.sh` and `terraform/` in the Claude Gateway on Google Cloud example**

The `examples/gateway/gcp` directory of the anthropics/claude-code GitHub repository contains two pieces of automation for putting Claude Gateway on Google Cloud with Agent Platform (formerly Vertex AI) as the upstream. One is a script and the other is a directory.

| | `setup.sh` | `terraform/` |
|---|---|---|
| What it does | Scripts the walkthrough end to end | Provisions the full architecture |
| How it works | Via `gcloud` | Two-pass apply |
| What to read with it | The walkthrough | `terraform/README.md` |

The script is tied to a written guide. That walkthrough is published at https://code.claude.com/docs/en/claude-apps-gateway-on-gcp, and `setup.sh` carries it out from start to finish with `gcloud`. The `terraform/` directory is applied in two passes rather than one, and its own README, `terraform/README.md`, is where the two-pass apply is described.

Beside them in the same directory is a `Dockerfile` with a different job: it is the definition of the runtime image for the `claude gateway` binary.

Neither the script nor the Terraform directory is offered as a supported production deployment. Anthropic supplies these files, like the others in the directory, as a working example of reference deployment artifacts, and tells users: "Adapt them to your own environment."